# FAQ: Observing and Enforcing Preserved Thinking on the Claude API

Preserved thinking ties each `thinking` block's `signature` to the system prompt, tools and earlier messages that produced it. On models that have it, such as Claude Fable 5.2, Claude Fable 5.1 and Claude Haiku 5.5, editing that history invalidates the blocks that follow the edit. These questions concern the beta header `anthropic-beta: thinking-binding-controls-2026-08-01` and the field `thinking.block_binding.prefix_mismatch_behavior`.

**Our diff of consecutive requests is clean. Are we finished?**
No. Only the API's response establishes whether blocks survived. A diff run on the client is blind to media bytes served behind a URL and to any part of the request that the capture left out. It can also err the other way and flag a change that the API tolerates.

**Can we look for edits in production without affecting users?**
Yes. Send the header and omit `block_binding`. Enforcement is not switched on by the header, and the model's input is unaltered. When such a request gets no error, the API records the check and reports every failing block as a `thinking_mismatch_allowed` entry in the response's `input_transformations` array. This is the zero-risk way to locate edits.

**Will that show what enforcement costs?**
It will not. For the cost, set `prefix_mismatch_behavior` as well as the header. The field is the opt-in, and it applies request by request.

**We set the field, forgot the header, and got a 400. Did the check reject our history?**
A 400 ending in `block_binding: Extra inputs are not permitted` is what the API currently returns for the field without the header. It says nothing about the history and is no evidence that the check ran.